A developer's delivery-routing agent reasons at length before calling a traffic lookup tool. Since that reasoning gets resent with every step, she plans to tag each piece of it as cacheable by hand.

Claude API prompt caching doesn't allow that. Thinking blocks, which hold Claude's reasoning in an assistant turn, cannot be explicitly marked with `cache_control`, the field that sets a cache breakpoint.

They still end up cached. On later API calls that carry tool results, the thinking blocks get cached along with the rest of the request content. Tool use is the common case: the agent passes back the assistant turn containing the thinking block and `tool_use` block, then adds the traffic result in a user turn. This behavior happens even when no explicit `cache_control` markers are present. Her routing agent should return the thinking blocks to continue the conversation and skip the manual tagging.